`pairing` is the default direct-message policy of the Claude Code Discord plugin. When an unknown sender DMs the bot, the message is dropped and the sender receives a 6-character code. The owner then acts on that code from the assistant session:

```
/discord:access pair a4f91c
/discord:access deny a4f91c
```

The `pair` command approves the sender, adds them to `allowFrom` (the list of users allowed to DM) and sends a confirmation on Discord; later messages from them pass through. The `deny` command discards the pending code, and the sender is not notified.